The scientific cofounder of an early biotech startup has a detailed project plan but nothing short enough to show a potential partner, and her references are scattered across folders. In Anthropic's bio-research plugin, the scientific-problem-selection skill has a complete workflow called Skill 9, the Meta-Framework, whose deliverable package covers both gaps alongside its eight core documents.

Three communication materials come with it: `Presentation_3slides.pptx`, `Summary_1page.pdf` and `Elevator_Pitch.txt`. They are developed in Skill 8 (Integration), whose checkpoint asks whether the researcher can communicate the project compellingly in 1 minute, 5 minutes and 1 page.

The reference library is a single file, `Key_Papers.pdf`, an annotated bibliography of 30-50 papers. It is organized under four headings: Ideation, Technical, Impact and Pivots. She can look under Technical when a partner asks about methods.